**Request hook installation on a VM**

A request hook for Claude Code's self-hosted Agent Proxy, the `request` executable that blocks or answers requests, takes two steps to install on a VM. First, add `SELF_HOSTED_AGENT_PROXY_HOOKS_DIR` to the proxy's unit, which is its systemd service file. Second, place the hook with mode 755 and ownership `root:root` in a folder that also has mode 755 and ownership `root:root`, such as `/etc/agent-proxy/hooks`. These permissions let the proxy's account run the hook without being able to change it.